# Configuration review: a Claude Desktop policy for Code sessions

**Proposal.** The draft lists one internal host in `allowedEgressHosts` and one project folder in `allowedWorkspaceFolders`. Its description says: "Nothing in a Code session can now touch other hosts or files."

**Comment 1: a host is missing.** The team's test script calls `api.anthropic.com`. Where the sandbox runs, the network sandbox permits only listed hosts, so add it. The same goes for any shell command or HTTP hook that calls the inference provider or the OTLP collector.

**Comment 2: Web Fetch isn't confined by this list.** The key creates `WebFetch` allow rules for the listed hosts, except entries that open a host to Web Fetch alone. Those rules don't block other hosts.

**Comment 3: the folder list covers session start and writes more than reads.** The app refuses to start a session outside the listed folder, called an allowed root, and sandboxed shell commands can't create or change most files elsewhere. They can still read outside it unless `blockReadsOutsideWorkingDirectories` or a `Read(…)` rule hides the files.

**Comment 4: "nothing" is wrong.** Command hooks, local (stdio) MCP servers, Claude Code mods, and other processes that Claude Code starts all run outside the sandbox. They can reach unlisted hosts, modify files beyond the roots, and read what `blockReadsOutsideWorkingDirectories` hides from shell commands.

**Requested changes.** To limit which of these run, set `isLocalDevMcpEnabled` to `false`, turn off user hooks, and stop user-installed mods from loading. Reword the description to say that the shell limits depend on a running sandbox.